**Right scope, right Bundle ID, Claude Enterprise plan. Anything else that could keep us from adding Claude Tag domain entries?**

Yes, the organization itself can be the limit. Some organizations can neither add nor update domain entries, which are the rules in a Claude Tag Bundle that allow or block Claude's network requests to named hosts. They are known as organizations with restricted changes. Organizations that store data outside the US are among them, though the group isn't described as limited to those. Being on Claude Enterprise is required for the Claude Tag API, which is in beta, and the `write:claude_tag` scope is required for making changes, but neither tells you whether your organization falls in the restricted group.